`client.beta().agents().create`, the Anthropic Java SDK call that makes a Claude Managed Agents agent (beta), should not be placed in the request path. Agents are persistent and are referenced by ID, so in production the call belongs in setup, and request handling uses the ID stored from it. Creating agents in code is intended for situations where an application must provision them programmatically.